An LLM judge, the second model that grades answers in an eval, should be tested once on cases that code can also grade, to see whether the two graders agree. Claude Academy's Meridian example, built on a fictional consultancy's project reports, used reports with no risk section, whose expected answer is `null` and can be checked by exact match. Agreement there doesn't establish that the judge is reliable on free text. Grading free text is the judge's real job, and code can't help with it.